**Describing columns and typical queries for a table**

For each documented warehouse table, 2-3 common query patterns should be written down, and the important columns should be laid out in a table with four parts: column name, type, description and notes. The query patterns go under the heading Sample Queries and the column listing under Key Columns. Both requirements come from the table documentation standards of data-context-extractor, which builds company-specific data analysis skills and ships in the data plugin of Anthropic's anthropics/knowledge-work-plugins repository.